`web_search`, `web_fetch` and `code_execution` are server-executed tools in the Claude API, matching three use cases: web search, web fetch and a code sandbox. After the developer enables one in a request, Anthropic performs the operation. The developer reads the results instead of producing them and never constructs a `tool_result` block for these tools. The response shows what ran and what came back in `server_tool_use` blocks, and in the common case execution has already finished by then.